Who can see an environment, every account or only the account that owns it, is decided in the Anthropic Terraform provider by the `scope` argument of `anthropic_beta_environment`. Restricting it to the owner looks like this:

```terraform
scope = "account"
```

That value is rejected for API organizations, which can use only "organization", the setting that exposes the environment to all accounts. Leaving `scope` out produces a default based on the type of organization.